**Keeping the top setting while trimming the bill**

Engineers building a chess analysis engine measured better results from Claude Sonnet 5.5 at `max` effort, its highest setting for how much it thinks, so they want to stay there. What they don't want is the self-started reviewing, sometimes by subagents, that can follow a finished task at `xhigh` and `max`. A system prompt addition directs that thoroughness to the task itself:

```text
When the work the user asked for is done and its checks pass, stop and report. Don't start extra rounds of review or hardening on your own, and don't launch reviewer subagents unless the user asked for a review. If you think a deeper review is worth doing, say so at the end.
```

In testing on coding tasks at `max` effort, this text stopped Claude Sonnet 5.5 from launching reviewer subagents and cut session cost by about a third, with no change in quality. The main agent's own review rounds become less frequent but aren't removed entirely, so the team should still expect some.